**Q: My repo has a symlink, and when I `@` mention it in Claude Code I see `not read: symlink is broken or leaves the project`. Which problem is it, and how do I get Claude to see the file?**

That one message covers two situations, so check the link to find out which applies.

- **The symlink is broken.** Repair it.
- **The symlink works but points outside the project.** Ask Claude to read the file that the link points to.

Either way, the `@` mention didn't bring the file's contents into the conversation, which is what the `not read` prefix tells you. For a working link, a plain request such as "Read the file that this symlink points to" does the job.